`output_behavior` decides where a dream in the Claude API's Dreams API (research preview) puts its result. A dream is an asynchronous job that reads a memory store and past sessions and writes a reorganized version of the store. By default the result goes to a new memory store, and the input memory store is not changed. With `output_behavior` set to `update_existing`, the dream writes its result into the input memory store instead.